**Q: I keep getting errors when I try to link my Claude Console organization for the monthly API credits. Any tips? My Console login is my work email and my claude.ai login is my personal one, if that matters.**

There are two recommendations for the linking flow, which is how Max, Ultra, and Team plans claim their monthly API credits. First, sign in to the Claude Console with the same email you use on claude.ai. Yours differ, so start there. Second, if you're seeing errors during the linking flow, try again in a few hours.